`--no-browser` is a flag of `ant auth login`, the OAuth sign-in command of the Anthropic CLI. It is for remote hosts where no browser is available. With the flag, `ant` prints the authorize URL and then accepts the code back in the terminal.

```sh
ant auth login --no-browser
```

The sign-in is still interactive. Unattended workloads such as CI, servers and containers should use Workload Identity Federation.